One build of a car-wash chain's review-reply tool runs on staging and production machines. Its C# startup code has grown a long block that reads settings and passes each one to the Claude client, and the developer wants to know how much of it can go.

The Anthropic C# SDK reads its own environment variables. An `AnthropicClient` created with no arguments is configured from `ANTHROPIC_API_KEY`, `ANTHROPIC_AUTH_TOKEN` and `ANTHROPIC_BASE_URL`:

```csharp
using Anthropic;

AnthropicClient client = new();
```

Each machine can hold its own values while the code stays identical. Manual configuration remains available through properties such as `ApiKey`, and the SDK accepts a blend of both styles. If the tool should keep supplying the key in code while each machine's `ANTHROPIC_BASE_URL` decides the address, only the key is assigned:

```csharp
AnthropicClient client = new() { ApiKey = "my-anthropic-api-key" };
```